The Claude organization data export, which Primary Owners of Team and Enterprise plans can run, contains two kinds of data: conversation data and the user data for the organization. Artifacts appear in it as links. Two categories are left out. Security center attestation data is not part of the export, and neither are the Word, Excel, PowerPoint, or PDF files that Claude creates.